# Changing a running MCP tunnel in Claude Enterprise

An MCP tunnel in Claude Enterprise runs as a tunnel stack that includes a proxy and a tunnel client. Applying a change means rolling edited values or config files out to that stack while it is live, and the goal is to interrupt as few calls as possible. The shutdown behavior of the tunnel client supports that goal: once it begins to stop, it accepts no new requests, and calls that are already open get up to 60 seconds to finish.

Two situations begin somewhere other than the general procedure. The first is a research preview tunnel in claude.ai. Its page gives it away in one of three ways: a **Beta** badge, a **Beta token**, or the absence of a **Connect tokens** section. The owner of such a tunnel reads the guidance on upgrading from research preview first. The second is a move to a new release. That work starts in the upgrade procedure, which verifies and prepares the release, and only then continues with the apply-a-change steps.

The commands rest on a few conventions, unless a step says otherwise. Helm commands assume the file `values.yaml` and the name `mcp-tunnel`. Docker Compose commands run from the install's deployment directory. An install that was given another install name substitutes that name for `mcp-tunnel` in each step and command. Teams that deploy with Argo CD or `kubectl apply`, Kustomize included, use the Helm instructions wherever their own tool has none.

The work ends with a functional test: a tool call through the tunnel. The exception is when the change is one stage in another procedure, such as an upgrade, whose steps then continue.